**Experienced with billing APIs, new to Claude's. When does cost divided by usage give a rate I shouldn't trust?**

Two cases limit a rate derived from Claude's Usage and Cost Analytics API.

The first depends on the plan. On seat-based Claude Enterprise plans, `GET /v1/organizations/analytics/cost` and `GET /v1/organizations/analytics/usage` both reflect usage credits only. If you can't derive rates from that data, ask the account's owner for the current rates.

The second depends on the model. Some models have long context pricing, which means their prices change with prompt length. For such a model, check the derived rate against Anthropic's Pricing page before you use it in an estimate or a report.